**Testing MCP resource access from a CLI application**

Resource access in the Model Context Protocol (MCP) can be tested through a CLI application once the MCP client can read resources from the server. Type a question such as "What's in the @report.pdf document?" and watch for four behaviors. The system should show available resources in an autocomplete list, allow one to be selected, fetch its content automatically, and include that content in the prompt to Claude.